**Data freshness and date range in the Usage and Cost Analytics API**

The Usage and Cost Analytics API (beta) can group usage by `user_profile_id` to show which requests were attributed to end customers, on the Claude API and Claude Models on Google Cloud (Anthropic managed). Its data typically shows up within 4 hours, though 24 hours is possible. Long ranges have two drawbacks: the call can time out, and the totals include traffic sent before you began using user profile IDs. A short, recent range such as one day is the one to request.